`source` is the field that explains the origin of a Claude Enterprise member's spend limit. It appears on every member row returned by the Spend Limits API endpoint `GET /v1/organizations/spend_limits/effective`, and it names the level that the limit resolved from: `user` for a per-user override, `seat_tier`, `rbac_group` or `organization`. These four values should not be treated as a closed list. Scope types are an open set, so client code should fall through on a value it doesn't recognize instead of failing.